# Troubleshooting: your Claude Enterprise MCP tunnel setup doesn't start from scratch

The basic Docker Compose setup for an MCP tunnel in Claude Enterprise starts with an Owner creating a new tunnel. These entries cover situations that change the steps.

**The tunnel's page in claude.ai has no Connect tokens section.**
That is one sign of a research preview tunnel. The other signs are a **Beta** badge and **Beta token** on the page. Read the guidance on upgrading from research preview before going further.

**The tunnel exists and you want another install of it.**
Don't create a second tunnel. The Owner opens the existing tunnel's page and creates a new connect token, the token that a tunnel client connects with, named for this install.

**One Docker Compose install is running and you only need one more host beside it.**
Follow the Add a host procedure instead of the full setup. It copies the first host's files, so you also skip the forward proxy setup.

**The network sends traffic through a forward proxy.**
Set up the forward proxy before the rest of the deployment, unless that is already done for this install or you are adding a host. If the organization has an IP allowlist, an Owner adds the egress address of the deployment or its forward proxy.

**You aren't sure what the firewall must permit.**
It has to allow DNS and outbound connections on TCP 443 to the required hostnames.

**Your forward proxy images were built earlier.**
Compare the release that they were built on with the release that you are verifying now with cosign. If the two differ, build the images again on the release being verified.